**Repeated compaction with no model output (Managed Agents on Amazon Bedrock)**

Sometimes a Managed Agents session on Amazon Bedrock (beta) summarizes its context again and again, and between those compactions the model sends no message and calls no tool. Once that run of consecutive compactions reaches its maximum, the turn is stopped, even though no request has failed. A client reading the session's events sees this as a `session.error` whose `error` is a `BetaManagedAgentsCompactionLimitReachedErrorObject`.